An engineer filing his first patent wonders why, years ago, his company's outside counsel billed so many hours before a single claim was written. What was the attorney doing all that time?

Anthropic's case study on Solve Intelligence, an AI product for patent work built on Claude, describes how applications were made before AI tools. The document was written by hand. The attorney read the disclosure materials, then interviewed the inventors to pin down exactly what made the technology novel, and then scoped the claims so they captured that novelty. The care was necessary because a patent is only as strong as the document behind it, and one missed detail could weaken a client's patent. Every hour spent poring over documents was also an hour not spent with the client.